A wedding-planning service keeps one record per couple on Claude Models on Google Cloud (Anthropic managed), the platform that Anthropic operates. Its Java backend fails on every call that saves such a record.

These records are user profiles, and the first thing to check is the SDK client's version, because older clients fail on user profile calls on this platform. The failing versions are:

- Java before 3.3.0
- Python, Go and Ruby before 2.3.0
- PHP before 1.3.0
- TypeScript `@anthropic-ai/google-cloud-sdk` before 1.1.1
- C# `Anthropic.GoogleCloud` before 1.0.1

The wedding planner's fix is to move its Java dependency to the latest client. If the upgrade has to wait, the backend can call the organization-level base URL instead. Create, retrieve, list and update are available, while the docs don't list delete for this platform.